Priya manages implementation projects at a software consultancy. Every customer call ends the same way for her: she rereads the transcript, types up what was decided, lists who owes what, and then copies each action item into the team's tracker by hand.

Claude Tag can take over that write-up. When the call recorder posts a transcript in the project channel, Claude replies in that post's thread with the decisions and action items, files the tickets in the tracker, and publishes the notes as a page there. For this to work, Priya connects the tracker to the channel and gives Claude the job as a standing responsibility, a request sent once that applies to each later transcript. With proactive replies on, Claude handles each transcript post that tags it. She should still read the action items against the transcript before anyone starts on a ticket.